# Worked example: a style guide plus one extra rule in a Claude Code script

**Goal.** A developer wants Claude Code to summarize a README while following the team's style guide, stored in `style.md`, and to answer in French on this run.

**Choosing the flag family.** Claude should still act as a coding assistant here. The additions are output formatting and a per-invocation instruction for a `-p` (print mode, non-interactive) script, which is what the append flags are for. Appending leaves the default tool guidance, safety instructions, and coding conventions in place, so the developer supplies just the differences.

**Checking the version.** The plan uses `--append-system-prompt` together with its own file form, `--append-system-prompt-file`. Claude Code uses both from v2.1.283 onward, and `claude --version` shows which version is installed.

**The command.**

```bash
claude -p --append-system-prompt-file ./style.md --append-system-prompt "Always reply in French" "Summarize README.md"
```

**What Claude receives as its system prompt, in order:**

1. The default system prompt
2. The contents of `style.md`
3. A blank line
4. `Always reply in French`

Swapping the two flags on the command line changes nothing about this order. The file's contents come before the inline text even when `--append-system-prompt` is typed first.

**A variation.** Suppose the developer wanted to discard the default prompt and keep an appended rule. Either append flag can be passed alongside `--system-prompt` or `--system-prompt-file`:

```bash
claude --system-prompt "You are a Python expert" --append-system-prompt "Always reply in French"
```

In this form the default prompt is gone entirely, including its tool guidance and safety instructions.